`client.beta.sessions.events.stream()` opens the event stream of a Claude Managed Agents (beta) session in the TypeScript SDK, and it delivers only the events that occur after it opens. For that reason it is called before `client.beta.sessions.events.send()`, so the stream is live when the message goes out. This order is known as stream-first.

```typescript
const stream = await client.beta.sessions.events.stream(session.id);
await client.beta.sessions.events.send(session.id, {
  events: [{ type: "user.message", content: [{ type: "text", text: "Review the auth module" }] }],
});

for await (const event of stream) {
  console.log(event.type);
}
```